**A redacted 8D pack is a draft, not a sent document**

A redacted 8D pack is prepared in the customer's controlled template, treated as a draft and passed to a person rather than sent. Before any customer-facing material goes out, the quality owner has to review the diff of redaction changes and approve it. That review is the closing approval gate of Chain 2, as described in the redaction reference for root-cause-capa, a skill in Anthropic's Claude for Manufacturing plugin.